**Avoiding a second full download of the MCP Registry**

Once an aggregator, a downstream consumer with its own data store, has paged through the whole MCP Registry (in preview), it should not repeat that download on later runs. Each later run asks only for servers updated since a timestamp, holds that timestamp fixed across every page reached through `nextCursor`, and moves its checkpoint forward only when every page has been applied without failure. The timestamp is sent to `GET /v0.1/servers` in the `updated_since` query parameter.